Dr. Okafor, a computational biologist, used to have Claude Science execute analysis scripts right on her workstation. Now that option is unavailable to her, and her lab's system administrator wants to trace the cause rather than guess.

He queries the Compliance API endpoint `GET /v1/compliance/activities` and scans `ClaudeOrganizationSettingsUpdated` activities. Inside their `updates` arrays, the type `claude_science_local_execution_enabled` marks a change to the organization setting that allows members to have Claude Science run code on their own computer. That local execution takes place in the virtual machine of the Claude desktop app.

An entry with `previous_value` of `true` and `current_value` of `false` would show that the permission was turned off for the organization. Both fields are optional booleans that may be null. Running code in Anthropic-hosted cloud environments is a different setting, logged as `claude_science_cloud_execution_disabled`.